While reviewing tissue images, a histotechnologist regularly marks up what he sees, checks the marks that are already there, and removes the ones that turned out to be wrong. He wants to know whether Claude has a way to handle each of those steps.

The Concentriq LS plugin for Claude, listed in the Claude marketplace, includes four tools with annotation in their names:

```
create_annotations
delete_annotations
get_annotation
list_annotations
```

The names line up with his routine: creating annotations, deleting them, getting one and listing them. Three are plural, while get_annotation is singular. Creating annotations is also one of the abilities that the listing names when it describes connecting Claude to Concentriq LS. According to the listing, the plugin respects his existing Concentriq permissions, so Claude works only with images he already has access to.